`get_latent_time`, `get_velocity` and `get_expression_fit` are the methods that the scvi-tools skill's veloVI reference, in Anthropic's bio-research plugin, calls on a trained veloVI model named `vae`. Each is called with `n_samples=25`. Latent time, meaning pseudotime from velocity, is stored in `adata.obs`, while the velocities and expression states are stored as layers.

```python
latent_time = vae.get_latent_time(n_samples=25)
adata.obs["veloVI_latent_time"] = latent_time

velocities = vae.get_velocity(n_samples=25)
adata.layers["veloVI_velocity"] = velocities

adata.layers["veloVI_expression"] = vae.get_expression_fit(n_samples=25)
```